**Q: Compaction got switched off in my Claude Code setup. I figure I can override `DISABLE_COMPACT` in a settings file to bring it back?**

Not since Claude Code 2.1.311. That release changed `DISABLE_COMPACT` in settings files and in a mod's `$.env.set` so that they can only turn compaction off, not back on. Compaction is the step in which a summary written by the model replaces the conversation. The same release also improved how that step handles a missing summary: when the model's reply has no summary in it, Claude Code now usually asks for the summary once more before it replaces the conversation.